A crowdfunding platform has two codebases that need Claude: a Python worker that summarizes campaign updates and a TypeScript server that suggests headlines to creators. Both must use the Anthropic-run API billed to the company's Google Cloud account.

That offering is Claude Models on Google Cloud (Anthropic managed), and both languages have a beta client called `AnthropicGoogleCloud`. Python gets it as an extra on the main package:

```bash
pip install -U "anthropic[google_cloud]"
```

```python
from anthropic import AnthropicGoogleCloud

client = AnthropicGoogleCloud()
```

TypeScript gets it from a dedicated package:

```bash
npm install @anthropic-ai/google-cloud-sdk
```

```typescript
import { AnthropicGoogleCloud } from "@anthropic-ai/google-cloud-sdk";

const client = new AnthropicGoogleCloud();
```

Each codebase should use the latest SDK release. The clients need a workspace ID, which `ANTHROPIC_GOOGLE_CLOUD_WORKSPACE_ID` can supply; without it or a base URL, the client raises an error.